Resumable Messages works with eight models from the Opus, Sonnet and Haiku families. The feature resumes a paused turn and is in beta.

- Opus: `claude-opus-5-6`, `claude-opus-5-5`, `claude-opus-5`, `claude-opus-4-8`
- Sonnet: `claude-sonnet-5-6`, `claude-sonnet-5-5`, `claude-sonnet-5`
- Haiku: `claude-haiku-5-5`

Six Fable and Mythos models are supported in addition to these, which brings the full list to 14.